**What's the call for the newest checkpoint, and can I reuse the answer across runs?**

For the Access Transparency transparency log (beta), send your Compliance Access Key to `GET /v1/compliance/transparency_log/checkpoint`:

```bash
curl --fail-with-body -sS \
  "https://api.anthropic.com/v1/compliance/transparency_log/checkpoint" \
  -H "x-api-key: $ANTHROPIC_COMPLIANCE_ACCESS_KEY" \
  -H "anthropic-version: 2026-10-21"
```

A checkpoint is the signed statement that commits to every entry in your organization's log so far. Fetch it fresh each time and never serve it from a cache. A stale copy reports an old log size, so events that were served recently look as if no checkpoint covers them. A parent-organization key must also pass `organization_id` to name one child organization.